**Q: So Booz Allen's use of Claude Mythos was basically about reading more code per engagement, and more coverage was all they needed?**

No, coverage was only part of it. Booz Allen builds and deploys technology for defense, civil, national security and commercial missions, and its security assessments run for a fixed period. It used Claude Mythos Preview to review far more software than that window would normally allow, and also to identify weaknesses that could be strung together into exploit chains, meaning linked minor weaknesses that lead somewhere serious. Anthropic's October 6, 2026 article notes that wider coverage alone wouldn't close the gap. Real attacks usually chain small weaknesses across code, configuration, identity and deployment settings, and tracing those connections by hand across a large portfolio is slow even for a skilled operator.